The Coinbase connector for Claude has read-only access. With it, a user can view a Coinbase account in Claude, including balances, portfolios, past orders and fees, and can look up products and market prices. Trading is outside its scope. Its listing in the Claude marketplace states the limit this way: "Access is read-only; to preview or place trades, use the Coinbase app."